**Q: Where do I attach the Claude roles: workspace or project?**

On the project. With Claude Models on Google Cloud (Anthropic managed), you grant IAM roles such as `roles/claude.user` on the Google Cloud project. Granting and checking happen at different levels, though. When a request comes in, the permission it needs is checked on either a workspace or your Anthropic organization. `messages.create` is an example of a permission on workspace resources, and `usageAnalytics.list` is an example of one checked on the organization. So the workspace and the organization are where a permission gets evaluated, and the Google Cloud project is where you give someone the role that contains it.